**Grepping Claude Science transcripts for `mcp__` tool names gives zero hits. Does the Compliance API drop its connector calls?**

No, they sit inside code. Claude Science reaches connectors (MCP servers) from code that it runs through its `repl` tool, so no block in a local session transcript carries a connector's name. Parse the `input` string of each `repl` `tool_use` block and look for calls of this form:

```
host.mcp("<server>", "<tool>", ...)
```

Fetch these transcripts with `tool_use_input_max_bytes=-1`. At the 10,000-byte default, a long script can be cut before the connector call appears, while `-1` returns up to the server maximum of about 1 MiB. Don't count on the matching `tool_result` either: it holds connector output only where the code printed it.